Claude Enterprise spend limits come at two levels. The organization-level limit is the maximum spend for all usage across the organization, and the individual-level limit is the maximum spend for one specific user. They work as a hierarchy: a user can exceed neither their individual limit nor the organization limit, and whichever is lower governs. Both levels are set in Organization settings > Usage.